A customer of a bicycle maker has spent ten minutes in the iPhone app's support chat trying to describe a misaligned gear. Words are not working. Hannah, who leads the support team, wants agents to switch to video without sending the customer elsewhere or asking for the whole story again.

The partner-built Zoom plugin in Anthropic's knowledge-work-plugins repository describes this among its iOS Video SDK scenarios as "iOS-first support escalation". The scenario has the conversation transition from text support to live video in-app. It also says to persist case context while session state changes.

Hannah's engineers therefore have two requirements. The video session opens inside the same app where the chat began, and the details of the customer's case stay in place as the session moves from one state to another.